**Parallel sessions in git worktrees with Claude Code**

Parallel sessions in git worktrees are what the Claude Code team at Anthropic calls the biggest productivity unlock. The pattern is to run 3–5 Claude sessions at the same time, with each session isolated in a git worktree of its own. Claude Code has native worktree support built in, and `claude --worktree` starts a CLI session in an isolated worktree.